**Q: After reading a Skill with the Anthropic Terraform provider, how can I tell whether my team wrote it or Anthropic did?**

Check the read-only `source` attribute of the `anthropic_beta_skill` data source. It is a nested object, and its `type` string says where the Skill comes from. There are four possible values:

- `"custom"`: authored by the platform user and private to their workspace
- `"anthropic"`: published by Anthropic, shared and read-only
- `"anthropic_example"`: an Anthropic-published sample Skill
- `"plugin"`: resolved from an installed plugin

```hcl
output "skill_origin" {
  value = data.anthropic_beta_skill.example.source.type
}
```

A user-authored Skill reports `"custom"`. A Skill published by Anthropic reports `"anthropic"`, or `"anthropic_example"` if it is a sample.